The Zoom plugin for Claude, a partner-built plugin in Anthropic's knowledge-work-plugins GitHub repository, recommends in its WebSockets troubleshooting guide how to fix a Zoom WebSockets subscription that receives no events. The developer should confirm the subscribed event topics in Marketplace and then generate an event that was actually subscribed to. The guide also advises logging the raw incoming messages and validating how the client parses them.